The header `anthropic-workspace-id` carries a workspace id, a value of the form `wrkspc_...`. It applies when a Claude API key is not scoped to a single workspace. With the Anthropic Java SDK, the header is attached while the client is being built: `.putHeader(...)` on `AnthropicOkHttpClient.builder()` takes the header name as its first argument and the workspace id as its second.

```java
AnthropicClient client = AnthropicOkHttpClient.builder()
    .fromEnv()
    .putHeader("anthropic-workspace-id", "wrkspc_...")
    .build();
```